Every morning, the developer of a dog-walking scheduler pastes a secret string into a Ruby file to try out Claude on her laptop, and every evening she deletes it before committing. One day she will forget.

The routine is unnecessary with the Anthropic Ruby SDK. For local development, the preferred client takes no arguments:

```ruby
require "anthropic"

client = Anthropic::Client.new
```

Created this way, `Anthropic::Client` resolves its Claude API credentials from the environment. It can use `ANTHROPIC_API_KEY`, or `ANTHROPIC_AUTH_TOKEN`, or a profile made by signing in with the command `ant auth login`. She sets up one of the three, and no key appears in the code.

One caution applies to the profile: through at least gem version 2.22.0, the client doesn't renew that sign-in, so calls return 401 after it expires until `ant models list` renews it.